# Reference card: WIF rule endpoints and list iteration

This card covers federation rules in the Claude Admin API. A Workload Identity Federation (WIF) rule binds an identity provider's issuer to a service account. Paths sit under `https://api.anthropic.com`, and each request needs the API version header and an `org:admin` OAuth token.

| Goal | Method and path |
| --- | --- |
| Read one rule | `GET /v1/organizations/federation_rules/{rule_id}` |
| Update one rule | `POST /v1/organizations/federation_rules/{rule_id}` |
| See where the rule can mint tokens | `GET /v1/organizations/federation_rules/{rule_id}/workspaces` |
| Add a workspace | `POST /v1/organizations/federation_rules/{rule_id}/workspaces` |
| Remove a workspace | `DELETE /v1/organizations/federation_rules/{rule_id}/workspaces/{workspace_id}` |

## Which lists are paged

Lists of service accounts, federation issuers and federation rules come in pages. `limit` sets the page size, accepts 1 to 100, and defaults to 20. To continue, send the response's `next_page` value as the `page` query parameter. Archived resources stay hidden unless the request includes `include_archived=true`.

A rule's workspaces list is the exception. It returns everything at once, so no cursor handling is needed.

## Letting the SDK follow the cursor

Each Anthropic SDK requests later pages on demand while you iterate:

| Language | Iterate with |
| --- | --- |
| Python | `for` |
| TypeScript | `for await` |
| C# | `Paginate()` |
| Go | `ListAutoPaging()` |
| Java | `autoPager()` |
| PHP | `pagingEachItem()` |
| Ruby | `auto_paging_each` |
| Rust | `auto_pager()` |

The `ant` CLI fetches further pages as well. With these iterators, `limit` controls the size of each page rather than the total number of results.